Archiving a session ends the Claude Code process of a Claude Desktop SSH session, which runs on a remote machine. The step matters because on a Linux or macOS machine, the process keeps running after its task is done. The user archives the session, and has to do it while Desktop is connected to the remote machine.